**If Claude runs a script, is it touching my laptop?**

*Nervous beginner question. I'm calling the Claude API from my own machine and want to try the code execution tool. Will Claude's commands run in my terminal, next to my project files?*

No. Code that Claude runs through the code execution tool on Claude Platform executes in a sandboxed container, which is an isolated environment set aside for that code. Your terminal isn't where it happens.

The tool runs two kinds of code, Python and Bash, and the location is the same for each. A Python snippet that totals a column goes into the sandboxed container, and so does a Bash command that lists a directory.